**Edge cases, Claude API mixed-TTL caching: all breakpoints miss? Early 1h miss but final 5m hit?**

Billing uses three token positions: `A` is the last cache hit, `B` is the last 1-hour `cache_control` block after `A`, and `C` is the last `cache_control` block. Whenever `B` or `C` is larger than `A`, that is necessarily a cache miss.

If all breakpoints miss, `A` is zero. Nothing is billed as a read, tokens up to `B` are 1-hour writes, and `(C - B)` tokens are 5-minute writes.

If a 1-hour breakpoint misses but the final 5-minute breakpoint after it hits, `A`, `B` and `C` land on the same spot. Both write amounts are zero, and the entire cached prefix is billed as a cache read.